**I tried finding a token-refresh helper in the Anthropic SDK and failed. What do I send by hand for a Linked billing customer?**

No SDK covers `auth.claude.com`, so make the HTTP call yourself. In the Claude Platform OAuth beta, POST a `refresh_token` grant to `https://auth.claude.com/v1/oauth/token` with this JSON body:

```json
{
  "grant_type": "refresh_token",
  "refresh_token": "<the customer's refresh token>",
  "client_id": "clid_01ABcDeFgHiJkLmNoPqRsTuV",
  "client_assertion_type": "urn:ietf:params:oauth:client-assertion-type:jwt-bearer",
  "client_assertion": "<JWT>"
}
```

Replace the example `client_id` with your app's. The `client_assertion` is a JWT from your identity provider, issued for your app's **Expected audience** and set up as the app's client authentication. Keep automatic retries off for this request, because a late resend ends the customer's connection.